**The `task` object in `tools/call` params**

The `task` object inside `tools/call` params starts a Task in the persistent workflow example of Model Context Protocol proposal SEP-2322 (Multi Round-Trip Requests, created 2026-02-03):

```json
{
  "jsonrpc": "2.0",
  "id": 1,
  "method": "tools/call",
  "params": {
    "name": "echo",
    "task": {
      "ttl": 60000
    }
  }
}
```

The server responds with `result.task`, which contains `taskId`, `status` set to `"working"`, `statusMessage`, `createdAt`, `lastUpdatedAt`, `ttl` and `pollInterval`. SEP-2322 has Final status and is a historical record of the accepted design, so the current MCP specification decides wherever the two differ.